Dashboards for a crossword-generation app draw on Prometheus, which scrapes the agent servers from a namespace called `monitoring`. The operator is scheduling the rollout of an outbound proxy and doesn't want the graphs to go flat.

On Kubernetes, turning on the egress gateway of self-hosted Claude Managed Agents includes a server chart upgrade. That upgrade adds a network policy over the servers' pods, and the policy closes port 9464, the metrics port. Name Prometheus's namespace in `cma-server-values.yaml` to keep scraping:

```yaml
server:
  telemetry:
    prometheus:
      scraper:
        namespace: monitoring
```

There is one exception. If you set `egressGateway.ownAPIPortPolicy: true` to keep your own limit on port 8400, the API's port, don't set `scraper.namespace`. In that case, allow the Prometheus scraper on port 9464 in your own network policies.